For nuanced knowledge work, some people did not rely on one AI's answer alone and asked a different AI to check it. Ten accounts of this practice came up when Anthropic interviewed 129 Claude Academy participants, mostly long-term daily Claude users, about vetting Claude's output. The finding appears in Anthropic's Education Report on how people check Claude's work, which makes no claim about how widespread second-AI checking is outside that group.